**My tool's error handler never fired on broken JSON**

*Hey all. I put a `try`/`except` inside my `@beta_tool` function to deal with unparseable arguments from Claude. My script crashed with a `ValueError` anyway, and the function's log line never printed. What happened?*

Your function was never called. When streamed tool input can't be parsed, the beta tool runner in the Claude API's Python SDK skips the call entirely, so code inside the tool cannot catch the problem. The failure shows up as a `ValueError` while you iterate the per-turn stream that `client.beta.messages.tool_runner(..., stream=True)` yields.

Move the handler outward so that it wraps the `for ... in runner` loop. To continue after the error, start a new runner from a conversation history that you copied while iterating.